Loopio's Claude Marketplace listing presents the Loopio plugin as a way to make Loopio "a native part of your AI tech stack." The same sentence describes the result as "providing a governed backbone for your sales and response workflows." Both phrases are Loopio's own characterization. The plugin connects Claude to Loopio, an AI-powered RFP (request for proposal) and proposal response platform, and requires an active subscription.